On 2026-08-24 a Model Context Protocol (MCP) community group for scientific and engineering use cases recorded its first charter. The leadership table in that charter had one entry: the role of Facilitator, held by Cory Kinney (GitHub @corykinney), with the term given as Initial. The group chartered on that date was the MCP Scientific Computing Interest Group.